**`--session-id` in the Claude Code CLI**

`--session-id` tells Claude Code which session ID to use for the conversation. The flag has a format requirement: the value has to be a valid UUID, so a free-form label such as `my-feature-work` doesn't qualify. A correct call looks like this:

```bash
claude --session-id "550e8400-e29b-41d4-a716-446655440000"
```

A human-readable display name is set with a separate flag, `--name` (or `-n`), and that name appears in `/resume` and the terminal title.